document-code-change is a skill in the GitBook plugin for Claude. It automatically documents a change made in a product's code. Several kinds of starting material work as input: the skill can be pointed at a ticket, a pull request, a thread, pasted context or an existing docs draft.